Simone, a privacy lawyer, already has a tool that examines one regulation closely whenever she asks. What she lacks is something that notices the changes worth examining in the first place, without reporting all of them.

The tool she has is `reg-gap-analysis`, in the privacy-legal plugin of Anthropic's claude-for-legal repository. The README of the `regulatory-legal` plugin in the same repository describes that plugin as the automated version of `reg-gap-analysis` and suggests pairing them: regulatory-legal watches, and `reg-gap-analysis` deep-dives.

The README names materiality filtering, the sorting of changes by what matters to the user, as the plugin's value. Everything is "technically a regulatory change," so the plugin learns what actually matters in her practice. Simone can let regulatory-legal surface a change and then take it to `reg-gap-analysis` for the closer look.